**Off on Monday, on again Friday: what's in the Activity Feed?**

*Concrete case. We disable the Compliance API Monday morning and re-enable it Friday morning. What does `GET /v1/compliance/activities` give us afterward?*

Split the week into three parts. Events recorded before Monday morning are kept, since turning off the Compliance API doesn't delete earlier Activity Feed events. Activity between Monday and Friday morning isn't recorded, and it can't be recovered later. Recording starts again at the moment you switch the Compliance API back on, so activity from Friday morning onward is captured.

One exception can fall inside the gap. If your organization is enrolled in Access Transparency, those events are recorded throughout, and the Activity Feed returns them once the Compliance API is on.